**`xhigh` versus `max` on Claude Sonnet 5: what's the difference?** Both sit above the default, and the names don't tell me much. I'm building an agent that refactors large repositories.

**Answer:** Both are levels of the effort parameter, which trades token spend against intelligence and defaults to `high` on Claude Sonnet 5. `xhigh` means extra high effort, and it is the recommended setting for the hardest coding and agentic use cases, which makes it the one to choose if your refactoring work is that demanding. `max` delivers absolute maximum capability and places no constraints on token spending. At either level, leave headroom in `max_tokens`, because that hard limit on total output has to accommodate thinking and tool calls.